Whether refused text carries over to a second model depends on position: the text needs a tool result somewhere after it. Text from the refused output with no tool result following it stays invisible to the model that continues the turn. Developers meet this condition when Claude refuses a Claude API request that enables the Resumable Messages beta and another model takes over, either through a retry with the resumption token or through server-side fallback. It is one of the feature's fallback block rules.